# What `"drop_block"` touches, and what it leaves alone

On Claude models with preserved thinking, including `claude-mythos-5-1` and `claude-opus-5-6`, a thinking block that fails the prefix check (content before it changed after it was produced) can be handled by `thinking.block_binding.prefix_mismatch_behavior`, a Messages API setting that needs the beta header `thinking-binding-controls-2026-08-01`. The value `"drop_block"` acts on the request in flight. The history your application stores is untouched. Several practices follow from that distinction.

**It reports well.** Because the request succeeds, `input_transformations` can list all invalid blocks. That makes `"drop_block"` the right value for the test step where you break something on purpose. For real test sessions `"error"` is the better value, since a change made by your code then fails the build with a 400.

**It doesn't clean.** After removing a secret, personal data, or injected text from a conversation, the related thinking would remain in storage under `"drop_block"`. Delete the invalid thinking yourself in that case, and wherever the setting can't be sent.

**Deleting has rules.** Start at the block named by the "bound to a different conversation" error and remove it along with each `thinking` and `redacted_thinking` block that follows. Stopping at one block just moves the error to the next. When the history includes `role: "system"` messages or back-to-back messages of one role, remove all blocks of both types. Everything else stays, the request goes out again, and the deleted blocks never return.

**It can end.** Suppose thinking 1 and 2 are dropped on each request while 3 and 4, produced afterward, are kept. Remove 1 and 2 from storage, keep 3 and 4, and the conversation passes with `"error"`, provided nothing else has changed.